Fonts such as Lora, Work Sans, Geist Mono, JetBrains Mono and IBM Plex Mono come from third parties and appear in the attribution notices of Anthropic's skills repository. All of them are listed under one license, dated 26 February 2007: Version 1.1 of the SIL Open Font License, abbreviated OFL. Its text is reproduced in THIRD_PARTY_NOTICES.md in the anthropics/skills GitHub repository.